# Why did the run stop? Sorting out halts on Amazon Bedrock

With `platform = "bedrock"`, the Anthropic Terraform provider manages Claude Managed Agents on Amazon Bedrock. Three conditions halt a run, and these questions separate them.

**Is `AWS_BEARER_TOKEN_BEDROCK` set in the shell or job?**
If so, it is enough to stop the provider. The variable supplies an Amazon Bedrock API key, a credential that Claude Managed Agents doesn't accept. Unset it so that AWS request signing is used.

**Which AWS account do the signing credentials belong to?**
They come from one of two places: the profile named in `aws_profile`, or the default AWS credential provider chain. The provider continues only when they belong to the account given in `aws_account_id`. The same check applies to Claude Platform on AWS (`platform = "aws"`). In this block, credentials from any account but `123456789012` end the run:

```hcl
provider "anthropic" {
  platform       = "bedrock"
  aws_region     = "us-east-1"
  aws_account_id = "123456789012"
}
```

**Does the output say `Cannot tell whether the resource exists`?**
A run that reads or deletes a resource gives this message in two situations. In one, your AWS account has no Claude Managed Agents in the region set by `aws_region`. In the other, the Amazon Bedrock project that `workspace_id` names doesn't exist. Whichever applies, Terraform keeps the resource in state.

| Condition | Where to look |
|---|---|
| Bedrock API key present | `AWS_BEARER_TOKEN_BEDROCK` |
| Credentials from another account | `aws_profile`, the default chain, `aws_account_id` |
| Existence of a resource unknown | `aws_region`, `workspace_id` |